The plant-identification app at a garden center shows a species name and a watering schedule, and the developer now wants a toxicity note for pets as well. He added "also include `pet_safety`" to the prompt, but the JSON that comes back never contains that key.

The app uses structured outputs on the Claude API, the feature that makes Claude's response follow a JSON Schema. In these schemas `additionalProperties` has to be `false` on objects, which leaves Claude able to return only the keys that the schema names. A prompt can't add one. Each key must appear in `properties`, or be a field of the class or schema handed to the SDK.

```json
{
  "type": "object",
  "properties": {
    "species": { "type": "string" },
    "watering": { "type": "string" },
    "pet_safety": { "type": "string" }
  },
  "required": ["species", "watering", "pet_safety"],
  "additionalProperties": false
}
```